**Worked example: long-running work with Claude Code 2.1.353**

Suppose a developer uses Claude Code in the cloud, in a script and in a local terminal on the same project.

**In the cloud.** The project's packages live in the company's own registry. Claude Code on the web now offers `with-network-secrets` for cloud environment setup scripts, so the developer puts it before the command that needs the environment's network secrets:

```bash
with-network-secrets <command>
```

One internal server supports only DSA. The developer schedules its update, because cloud connections to servers limited to DSA or the original Diffie-Hellman are deprecated and end on or after January 4, 2027.

A workflow, which runs agents, is underway when the cloud session restarts. In cloud and Remote Control sessions, a workflow can continue by itself after a restart, and on resuming it no longer reruns agents that had finished out of order.

**In a script.** The developer runs `claude -p --output-format json`. Background work starts another turn, and the answers from the earlier turns appear in `earlier_results`. Skills from MCP servers, generally available as of this release, are also an option for the project.

**In the terminal.** The sandbox blocks a site, and `ctrl+x d` denies it and goes on to the next prompt. The developer deletes another site's rule in `/permissions`; because the session is in the foreground, its "always allow" ends without a restart. Typing `/background` brings a question first, since a running sandboxed command would lose network access. Had a gateway's managed settings turned on `sandbox.autoAllowBashIfSandboxed`, Claude Code would have asked for approval.